Anthropic's orchestration layer is where the agent loop of Claude Managed Agents runs. The loop consists of Claude plus its tool calls. It does not run inside the container. The container is an isolated compute instance in which the agent's tools execute, covering bash, file operations and code. The link between the two sides is the tool call: the loop on the orchestration layer acts on the container by issuing tool calls to it.